**Letting Claude check its own output in a skill**

For Claude to check its own work while running a skill, the skill's instructions need to state what a good result is. With financial reports, that would mean spelling out the quality thresholds, the validation checks, the formatting standards and the sections that are required. Anthropic lists this among the best practices in its guide "How to create Skills," where the recommendation is to define success criteria and write them into the skill.